Seven Opus IDs can serve as an agent's model: `claude-opus-4-5-20251101`, `claude-opus-4-6`, `claude-opus-4-7`, `claude-opus-4-8`, `claude-opus-5`, `claude-opus-5-5`, and `claude-opus-5-6`. Four Mythos IDs qualify as well, namely `claude-mythos-preview`, `claude-mythos-5`, `claude-mythos-5-1`, and `claude-mythos-5-2`. Fable adds three more with `claude-fable-5`, `claude-fable-5-1`, and `claude-fable-5-2`. Together these fourteen make up the Opus, Mythos, and Fable share of the supported models for Claude Managed Agents, which is in beta.